Tomás, an engineering student, asked Claude in Chrome to compare five laptops and got back a Google Doc table far wider than he wanted, full of details that play no part in his decision.

The cause was an open-ended request. When Claude in Chrome, the browser extension for paid plan subscribers, is not told which specs matter, it pulls everything it finds on the product pages, and that can make the table wider than needed.

For a comparison of several products, it helps to name the priorities upfront. Tomás can add a line like this to his request: "I care most about: processor, RAM, storage, screen size, battery life, and weight. Let me know which one wins on each category." The same approach applies to TVs, vacuums or other products: list the specs that drive the choice in the first message.